**Q: I'm new to Claude Code. Do I need to build my own helper agents, or does it ship with some?**

Claude Code comes with several built-in types of subagent, the term for an isolated Claude instance that works in its own context window. Anthropic's guide of April 7, 2026 lists three among them:

- **General-purpose agents** handle complex multi-step tasks.
- **Plan agents** research a codebase before presenting implementation strategies.
- **Explore agents** are optimized for fast, read-only code search.

The guide introduces these three with the word "including," so it doesn't present them as the complete set.